**Q: Can I dry-run a plugin marketplace to see whether it would sync into claude.ai before I actually hook it up?**

The Claude API has two validation endpoints for this, and the right one depends on where the marketplace is. For a marketplace held in a public GitHub repository, use Validate Plugin Marketplace Repository:

```
POST /v1/organizations/plugin_marketplaces/validate_repository
```

For a marketplace that you upload as a `.zip` of the marketplace directory, use Validate Plugin Marketplace Archive:

```
POST /v1/organizations/plugin_marketplaces/validate_archive
```

Both check whether the plugin marketplace would synchronize into claude.ai, and both do so without connecting or storing it. The repository check is described for public GitHub repositories.